Last quarter's savings memo for a meal-kit company's order assistant claimed a big reduction, yet reviewers could not tell which code was examined, how quality was checked, or what a task cost beforehand. The developer wants the next report to answer those questions up front.

The `/claude-api cost-optimize` workflow opens with Step 0, which establishes three things:

1. Scope: the code covered, its traffic classes (distinct workloads) and its platform.
2. Quality bar: the eval, test suite or outcome checks for the LLM calls.
3. Baseline cost per task: the cheapest honest number available.

Answers come from the request and the repository where possible, and from the developer where those are silent. All three are stated at the top of the report. The baseline value may read "pending Step 1" at first.